Ice-rink refrigeration controllers can go silent during a defrost cycle, and the facility's MCP (Model Context Protocol) server then waits without replying. The rink's developer searched the tool declaration on her Claude Managed Agents agent (beta) for a place to limit the wait.

The limit belongs on the MCP client inside the self-hosted sandbox worker, the process that forwards custom tool calls to the server. In Python, it is `read_timeout_seconds` on `ClientSession` (this import needs `mcp` 1.24 or later):

```python
from datetime import timedelta
from mcp import ClientSession
from mcp.client.streamable_http import streamable_http_client

async with (
    streamable_http_client(MCP_SERVER_URL) as (read, write, _),
    ClientSession(
        read, write, read_timeout_seconds=timedelta(seconds=60)
    ) as mcp_session,
):
    await mcp_session.initialize()
```

With the timeout set, a hung call becomes an error result instead of a stalled one, which is a faster and clearer failure. The worker keeps this one session open for its whole life.